**Q: Am I right that Anthropic's client-report skill defaults to returns after fees are deducted?**

Yes. The client-report skill, in the meeting-prep-agent plugin of anthropics/financial-services, states: "Performance must be calculated net of fees unless client/compliance requires gross". Net of fees means after fees are subtracted, and gross means before. Gross figures are therefore the exception, used when the client or compliance requires them.

A companion rule has no such exception. Reports must always include appropriate disclaimers and disclosures, and the skill names past performance and risk factors as topics for them. The report structure reserves its final page for disclosures and disclaimers.